**Cmd+F6 in Claude Docs: reaching the formatting toolbar**

Cmd+F6 (Ctrl+F6 on Windows) moves keyboard focus to the formatting toolbar in Claude Docs, Claude's editor for shared rich-text documents. Select some text first, then press the shortcut. Tab from the text never reaches this toolbar. After you use a formatting button, focus remains in the toolbar, which lets you apply more than one format in a row. Screen reader users should also enter with the shortcut: when the reader's own cursor lands on the toolbar by another route, some buttons, such as "Comment" and "Link," ask for the shortcut to be pressed first.